At two in the morning an alert starts an automated investigation, and Tomás, the on-call engineer, wants to click one link in the team chat and see what is happening. His alerting tool triggers a Claude Code routine, a saved prompt with repositories and connectors that runs in Claude Code on the web, through the experimental endpoint `POST https://api.anthropic.com/v1/claude_code/routines/{routine_id}/fire`.

The link he needs is already in the successful response, in the field `claude_code_session_url`. Its value looks like `https://claude.ai/code/session_01HJKLMNOPQRSTUVWXYZ` and points to the new session on claude.ai. The alerting tool can copy that value into its chat message. When Tomás opens it in a browser, he can watch the run, review the changes, or continue the conversation. This matters because the HTTP request neither streams session output nor waits for the session to complete.